**Resume and automatic pauses**

**Resume** is what the console on a self-hosted Claude Managed Agents server calls unpausing an agent. When the pause is an automatic one from risk detection, only an administrator can lift it. Lifting it may not last, because the next check by risk detection can pause the same agent again.